Giving a Claude call its own named step in an OpenTelemetry trace takes three moves in TypeScript. Get a tracer named after the service, open a span named after the step, and await the Anthropic SDK call inside the callback. An error from the call should not leave the span open, which is why the ending goes in `finally`. The functions are `trace.getTracer` from `@opentelemetry/api` and `tracer.startActiveSpan`.

```typescript
const tracer = trace.getTracer("my-service");

await tracer.startActiveSpan("summarize_issues", async (span) => {
  try {
    await client.messages.create({
      model: "claude-opus-5-6",
      max_tokens: 1024,
      messages: [{ role: "user", content: "Summarize the open issues" }],
    });
  } finally {
    span.end();
  }
});
```